**Environments in Claude Managed Agents**

Every Claude Managed Agents session runs its tools in a container, and the environment describes how that container is set up. Creating a session requires an `environment_id`, the identifier of the environment from which the container is built.

An environment is a reusable configuration template for spinning up containers in Anthropic's infrastructure. Because it is a template, one environment can serve many sessions, and a developer can keep several for different kinds of work. One environment might carry the packages for data visualization while another carries a different set for web development. Anthropic takes care of scaling, container lifecycle and work orchestration.

Part of the template is the network policy, which governs egress (outbound traffic from the container). Two policies exist:

| Policy | Behavior |
| --- | --- |
| `unrestricted` | Full egress, apart from a general safety blocklist |
| `limited` | Denies by default, with explicit opt-ins |

The `limited` policy has three opt-in fields: `allowed_hosts`, `allow_package_managers` and `allow_mcp_servers`. A block that uses all of them looks like this:

```json
{
  "networking": {
    "type": "limited",
    "allow_package_managers": true,
    "allow_mcp_servers": true,
    "allowed_hosts": ["api.example.com"]
  }
}
```

Each of the three fields is optional, so a `limited` block may include any of them or none. In this example, the container may reach package registries, the MCP servers configured on the agent, and the single host `api.example.com`.